Among the Claude API's `stop_reason` values, `schema_enforcement_failed` signals that the output never matched the schema the developer supplied. It calls for two actions: discard the output, and run no tools. Because `stop_reason` is available on the Messages response, a TypeScript application can test for this value before it parses content or executes anything:

```typescript
if (response.stop_reason === "schema_enforcement_failed") {
  // discard the output and run no tools
  throw new Error("Output never matched the schema");
}
```